**Claude in Chrome: plans, surfaces and the side panel**

Claude in Chrome is Anthropic's Chrome extension for having Claude work with webpages. It comes with the paid plans, which are Pro, Max, Ultra, Team and Enterprise. A subscriber can use it in three places: the Chrome side panel, Claude Cowork and Claude Code.

The side panel has two possible forms. On Pro, Max, Ultra and Team plans, it runs as a Claude Cowork session. Enterprise plans add a condition: an owner or admin has to enable two things for the organization, Claude in Chrome and Cowork in the cloud. Until both are on, Enterprise users get the classic side panel experience instead.

Running as a Cowork session has three visible effects. First, the panel has the same interface as Cowork on the web and on desktop, which explains why it may look different to someone who remembers the earlier panel. Second, conversations are saved to the user's history, so a conversation started in the side panel on one device can be reopened on another. Third, the panel starts in "Automatically approve" mode. In that mode Claude keeps working continuously and stops only when an action needs the user's approval.

A Max subscriber and an Enterprise employee can therefore see different side panels. The Max subscriber gets the Cowork version because of the plan alone. The employee gets it only after the organization's admin has enabled both Claude in Chrome and Cowork in the cloud, and the admin is the person to contact if it is missing. Features and functionality of Claude in Chrome may change as Anthropic develops it in response to user feedback and safety considerations.